**Design note: a batch research agent and a Q&A agent**

We run two agents on Claude Managed Agents (beta). The research agent checks hundreds of sources per job using dynamic workflows, where the agent writes a workflow and starts a run that divides the items among other agents. The Q&A agent answers single questions about documents.

*Review pass.* For the research agent, reading sources in parallel and merging the results gets through everything quickly, but the gain in quality comes from a second agent reviewing each item. We ask for that review in the system prompt and accept its price of about one more agent per source. For jobs that have to be cheap or fast, we would leave it out.

*Run size.* One run can use at most 1,000 agents. Our largest job has 700 sources, and a reader plus a reviewer for each comes to roughly 1,400. The prompt therefore has each agent take several sources on jobs of that size.

*Date and time.* Judging whether a source is recent requires today's date, which agents in a run don't have. We add this line:

```text
Take the current time inside the workflow and give the date and time to every agent.
```

The workflow can read a UTC clock today, so the approach works whether or not the agent has `bash`. The API makes no promise about that clock.

*Q&A agent.* It gets no reviewer. The second-agent pattern concerns the items of a run, and an agent answering one question at a time should produce each answer itself, with no extra checkers. For accuracy we give it the documents and tools it needs and tell it in its `system` prompt to check its own work before replying.